**Q: Claude Mythos Preview spends longer reasoning than my short classification prompts need. Which setting trims that down on the Claude API?**

Effort is the setting to change. Claude Mythos Preview always thinks, so no value of the `thinking` parameter will switch reasoning off. Sending `"thinking": {"type": "disabled"}` doesn't shorten anything: the request is refused with a 400 `invalid_request_error`.

To get less thinking, remove the `thinking` parameter from the request completely and pick a lower level for `output_config.effort`. The model runs in adaptive mode when `thinking` isn't specified, so it still thinks, and the lower effort level is how you keep that small. If your code has a shared branch that adds `"disabled"` for quick jobs, skip that branch whenever the model is Claude Mythos Preview.